After a long day of prospecting, a sales representative wants a personal dashboard that pulls in the calls he made and the AI-written summary of each one, so he can stop copying notes by hand. The colleague building it asks which permission is enough.

The Classic OAuth Scopes reference in the Zoom plugin, part of Anthropic's knowledge-work-plugins repository, places these APIs under `phone:read`, the Zoom scope (a named permission) described as "View your phone information". For call data it lists Get user's call logs, Sync user's call logs, Sync user's call history, Get call history detail, Get call log details, Get call element and Get User AI Call Summary Detail. The dashboard concerns only the representative's own calls, so that description fits. One similarly named API, Get user's call history, appears under `phone:read:admin` but is absent from the `phone:read` list.